**We're about to compare models for our own outbound email. How did Apollo run its comparison, and which model won?**

Apollo used a blind test designed by Tyler Phillips, its AI Product Lead. In Anthropic's customer story about the sales engagement platform, he described it this way: "We conducted a blind test, evaluating models across four metrics: accuracy, clarity, relevance, and tone." Claude 3.5 Haiku won with a 76% preference rate among Apollo users, and Phillips said that "Haiku had the highest preference rate by far." Apollo had initial concerns about cost because of its high messaging volume, but the test results were decisive in its choice of Claude.